The sec-default mod in Claude Code fails closed at `tool.list`, the event that decides the session's tool pool. Where the managed MCP server file cannot be read, every `mcp__` tool counts as the organization's and no addition stands. In three other situations the organization's listing stands whole: when there is no policy to read, when any listing refuses, and when a listing contains an entry that has no name.